Fallback credit supports the same ten models on four platforms: the Claude API, Claude Models on Google Cloud (Anthropic managed), Microsoft Foundry (hosted on Anthropic), and Claude Models on Google Cloud (Google managed). This Messages API beta, which cheapens a retry on another model after a refusal, covers Claude Fable 5.2, Claude Mythos 5.2, Claude Fable 5.1, Claude Mythos 5.1, Claude Fable 5, Claude Opus 5.6, Claude Opus 5.5, Claude Opus 5, Claude Sonnet 5.6, and Claude Sonnet 5.5.